**Q: My understanding is that the ai-snippet-builder skill in the Enginy plugin for Claude generates whole emails. Correct?**

Not quite. According to the Enginy plugin's Claude marketplace listing, `ai-snippet-builder` personalizes one line across a sequence, and full emails are the job of a different skill, `ai-message-builder`. The snippet skill creates reusable AI snippets, which are personalized pieces of text that can be used again across a sequence. The listing names three uses for them: opening lines, proof points and buying signals. Snippets also come with a fallback for cases when a detail is missing, so there is something to use when a prospect lacks the information that the line depends on.